**We juggle several credentials for the Claude API. Can I tell from a response which org and workspace a call landed in, or does that only work for non-default workspaces?**

You can tell, and it works for the default workspace too. Claude API responses carry two headers for this. `anthropic-organization-id` gives the ID of the organization that the request's credential belongs to. `anthropic-workspace-id` gives the ID of the workspace that the credential resolved to, for example:

```
anthropic-workspace-id: wrkspc_01AbCdEfGhJkLmNpQrStUvWx
```

The workspace header is present even when the request ran in your organization's default workspace, so your logging code can read it the same way in that case. Reading both headers shows where a given credential's requests are going.